**Q: I'm a parent organization admin in Claude. If I restrict an identity provider to its SCIM directory, I assume admins like me still get in regardless?**

That assumption is wrong: parent organization admins aren't exempt. With "Only people in its SCIM directory", only people the directory lists as active can sign in with that identity provider. The exceptions are parent organization owners and the primary owner of each organization under the parent, so owners can't lock themselves out.

The directory is the users and groups the identity provider syncs through SCIM, and the option needs directory sync set up for that identity provider. It's used with split domains (one domain, several identity providers), in beta for parent organizations enrolled in centralized management, on Enterprise plans and Claude Platform.